**Artifact reads in Cowork and claude.ai cloud sessions**

Cowork sessions and claude.ai cloud sessions received a stricter permission rule in Claude Code 2.1.257 (September 1, 2026). Reading an artifact that isn't yours now always asked you first. Auto mode was no exception: even with that permission mode active, the read waited for your answer. The change was specific to artifacts that do not belong to the user.